**Q: Fable is greyed out in `/model`. Why?**

If you use Claude Code on the Anthropic API, your organization's settings have disabled it. Claude Code 2.1.277 (September 18, 2026) changed Fable to always appear in the `/model` list on the Anthropic API, and made it greyed out only when your organization's settings disable it.

That gives two states on the Anthropic API: Fable is listed normally, or it is listed but greyed out because of an organization setting. The change was specific to the Anthropic API. If Fable is missing from the list there, run `claude --version` and check whether you have 2.1.277 or later.